**Q: A coworker says we'll start from a blank slate when our company turns on unified Claude. Do I lose my projects and old conversations?**

Your coworker is mistaken. When a Claude Enterprise organization moves to unified Claude, where chat and Cowork become a single experience, your chats, projects and session history carry over. That includes old Cowork sessions, with one detail to know: sessions you ran locally stay on the computer where you ran them.

The move isn't open to every organization yet. Unified Claude isn't available so far for those using zero data retention for Claude Code, the HIPAA-ready configuration, or customer-managed encryption keys.